The held-away-radar skill belongs to the Zocks Advisor Intelligence plugin in the Claude marketplace. It draws on a financial advisor's own recent meetings to produce a ranked pipeline of held-away asset opportunities. Examples of such assets are old 401(k)s, outside brokerage accounts, inheritances, business sale proceeds, real estate and spouse assets. Without the Zocks MCP connection the skill refuses to run, and uploaded transcripts cannot replace that connection.